On Claude Platform, fallback credit changes the price of one kind of request: the retry that follows a refusal and goes to a different model. A refusal can carry a credit token. If the retry sends that token, it is billed at cache read prices, and the conversation doesn't have to be paid into the cache a second time. Cache read prices differ from model to model, so no single rate applies to every credited retry. The feature is in beta and uses the header `fallback-credit-2026-07-01`.